"You have a large allowance for this job, and this much remains," says a line that a firmware-refactoring agent inserts into its prompt. The developer added it for an earlier model and wonders whether it still helps on Claude Fable 5.2.

The size of a token budget shown in the prompt changes how much Claude Fable 5.2 spends. In Anthropic's testing on coding tasks at `high` and `xhigh` effort, removing a large budget lowered cost with equivalent performance. The practical step is to run the refactoring tasks without the line and compare cost and results.

That finding concerns only text that a harness writes into the prompt. Task budgets, a beta feature of the Claude API, are a different thing, and the testing didn't cover them. The result says nothing either way about using that feature.